The lite report is the lighter alternative to the full viewer in the claude-api skill's eval hill-climbing workflow for Claude apps. It renders no artifacts and only links each trace file, the saved conversation for a case. The user and the analyzer, which reads transcripts to propose changes, open the referenced files directly. Every attachment `ref` should be relative to the flow root whichever report is used:

```json
{"kind":"pdf","ref":"baseline/inputs/case_3.pdf","alt":"source doc"}
```